**About a minute of stragglers**

Roughly one minute, plus whatever is already in flight: that is how long requests bearing an outdated signature may go on reaching an AI security server after its key is replaced. They are genuine requests from Anthropic, and a server holding only the new secret would turn them away. Verifying against the previous secret and the new one together keeps them from being rejected. The event behind this is rotation of the signing secret in Inference hooks (available only to Claude Enterprise organizations), where the cutover itself happens immediately.